Anthropic offers linked cloud accounts on AWS, Google Cloud, and Microsoft Azure. They show that you administer an account so that programs you're approved for can apply there. The three links differ in reach. An Azure subscription covers one platform, Claude in Microsoft Foundry. An AWS account covers two, Amazon Bedrock and Claude Platform on AWS. A Google Cloud project also covers two, the Anthropic managed and Google managed forms of Claude Models on Google Cloud.